**Telling Claude how the tests went**

For Claude to learn a test result from a background Bash script in Claude Code, the script stores a pass or fail message in `MSG` after `npm test` and prints it as JSON:

```bash
jq -nc --arg msg "$MSG" '{hookSpecificOutput: {hookEventName: "PostToolUse", additionalContext: $msg}}'
```

Before that, it finds out which file changed by reading the event from stdin, and it quits with exit code 0 when the path doesn't end in `.ts` or `.js`:

```bash
INPUT=$(cat)
FILE_PATH=$(echo "$INPUT" | jq -r '.tool_input.file_path // empty')
```

Together these steps form an async `PostToolUse` test hook.